`BetaDiagnostics` is an object in the Claude API's beta Messages reference that holds request-level diagnostics. It explains why the prompt cache could not fully reuse the prefix of an earlier request, the one named by `diagnostics.previous_message_id`. A related type, `BetaDiagnosticsParam`, is also described as request-level diagnostics, and it currently carries the previous response id for prompt-cache divergence reporting.